Configuring the forward proxy for a Claude Enterprise MCP tunnel is a request to your network team, made so that the tunnel stack can reach Anthropic through the network's HTTP forward proxy. The team applies the required forward proxy settings. One rule holds for every forward proxy: the connection gets neither a time limit nor a size limit. When the stack is already running, add a second request, which is to leave the direct route to Anthropic open until the tunnel client's `doctor` check passes and shows the client using the proxy.